A developer maintains an internal dashboard that forecasts a newsroom's spending on Claude. His spreadsheet multiplies every model's input price by 0.1 to price text that is read back from the prompt cache, and the forecasts keep coming out too high for some models.

The single multiplier is the bug. A prompt caching read is priced as a share of the base input price, and that share depends on the model:

- It is 2.5% on Claude Fable 5.2, Claude Mythos 5.2, Claude Fable 5.1, and Claude Mythos 5.1.
- It is 5% on Claude Opus 5.6, Claude Opus 5.5, Claude Sonnet 5.6, and Claude Sonnet 5.5.
- It is 10% on other models.

For Claude Sonnet 5.6, 5% of the $2 input price gives $0.10 per million tokens, half of what his formula produced. The spreadsheet needs a rate for each model.